**I assumed `claude mcp add --web` would write the server into my Claude Code config so I could give it a scope and custom headers. Where did it go?**

It went to your claude.ai account. With `--web`, Claude Code turns the remote MCP (Model Context Protocol) server into a claude.ai connector and leaves your Claude Code configuration untouched. That flag accepts just a name and an `https://` address.

When you want the server in your Claude Code configuration, or you need to choose a scope, send headers, or set OAuth options, drop `--web` and use `claude mcp add --transport http` instead.

For reference, `--web` needs a claude.ai login and Claude Code v2.1.330 or later (Pro, Max, Ultra) or v2.1.332 or later (Team, Enterprise).